**Our marketplace default is `available`. To get a plugin tracking that default again, I can just POST `available` to its `organization` target, correct?**

No, that does the opposite. In the Claude Enterprise Plugins API, setting the `organization` target stops inheritance even when the value matches the default. To restore inheritance, remove the plugin's organization-wide setting:

```python
client = anthropic.Anthropic()

client.organization.plugins.installation_settings.remove(
    "organization",
    plugin_id="plugin_01Hq3vX8kZcN2mB7pR4tY9wL",
)
```

After this Python SDK call, the organization-owned plugin inherits its marketplace's default again, `organization_installation_preference_inherited` becomes `true`, and the plugin follows any later change to that default. Settings held by individual groups are unaffected and stay in place. The Enterprise Admin API key needs the `write:plugins` scope.